Making it simpler for files, signatures and collaboration to pass through a Model Context Protocol–powered system is the stated purpose of a set of tools in the Claude marketplace. Their listing calls them "designed for seamless integration" and says that they reduce friction in any system of that kind. The tools in question make up the Lumin extension.